**Why does a pull request for our Claude worker's IAM principal add a custom policy with STS actions? I thought `AnthropicSelfHostedEnvironmentAccess` covered everything.**

The pull request has it right, since the managed policy is only part of the setup. A self-hosted worker for Claude Managed Agents (beta) on Claude Platform on AWS runs as an IAM principal, and that principal needs two AWS Security Token Service (AWS STS) actions on top of `AnthropicSelfHostedEnvironmentAccess`:

- `sts:GetWebIdentityToken`
- `sts:TagGetWebIdentityToken`

You grant the pair in a policy that you write yourself, which explains the custom policy. While reviewing, confirm that both actions are listed, not just the first, and that the managed policy is still attached to the same principal.